After a Workload Identity Federation (WIF) rule exists on Claude Platform, maintenance falls into two jobs: working on the rule's own settings, and working on the workspaces where it mints tokens. The Admin API gives each job its own paths, relative to `https://api.anthropic.com`:

```
GET    /v1/organizations/federation_rules/{rule_id}
POST   /v1/organizations/federation_rules/{rule_id}
GET    /v1/organizations/federation_rules/{rule_id}/workspaces
POST   /v1/organizations/federation_rules/{rule_id}/workspaces
DELETE /v1/organizations/federation_rules/{rule_id}/workspaces/{workspace_id}
```

The first pair reads and updates the rule. The second pair manages its workspaces, and the last line removes a single workspace.